**Choosing which agent gets archived on Amazon Bedrock**

To tell Claude Managed Agents on Amazon Bedrock which agent to archive, a caller puts that agent's unique identifier directly into the request path. In the curl example, the shell variable `$AGENT_ID` fills this slot, as in `/anthropic/v1/agents/$AGENT_ID/archive`. The beta Archive Agent endpoint, `POST /anthropic/v1/agents/{agent_id}/archive`, calls this string value `agent_id`, and the route has no other path parameter.